Lena's reporting MCP tool generates charts and returns them by reference. When a long call is moved to the background, her TypeScript Agent SDK app needs another place to find those files for its download list.

They come on the `SDKTaskNotificationMessage` for that call. When its `status` is `"completed"`, `resource_links` lists the files as `SDKMcpResourceLink` entries, each with a `uri` and a `name`. The field requires Agent SDK v0.3.257 or later and has the same 50-link and 64 KiB limits as `tool_use_result.resourceLinks`.

```typescript
function listFiles(message: SDKTaskNotificationMessage) {
  if (message.status !== "completed") return;
  for (const link of message.resource_links ?? []) {
    console.log(link.name, link.uri);
  }
}
```

The empty-array fallback matters because Claude Code omits `resource_links` when the result had no links, and on notifications for tasks that aren't MCP tool calls.